Jared Sires, while working as an account executive at Anthropic, saw his book of customers quickly grow to 600 or 700 accounts. He was taking 10 to 15 customer calls a day, and the account list kept expanding. As a result he stayed at his desk answering customer emails until 9 or 10 p.m. every night. In Anthropic's June 5, 2026 profile of him, he said, "It was almost impossible to manage my inbox."